The esign-proposals-and-documents component handles e-signature work inside Proposal & eSign Proposals, the Claude marketplace plugin by Automations.app. Its listing gives it four tasks: preparing proposals, contracts and documents for e-sign, planning signer order and signature fields, reviewing signed PDF evidence, and identifying eIDAS questions.